**`content` in running results and late results**

`content` obeys the usual `tool_result` rules when you use async tools on the Claude Messages API, both in a running result (`status: "running"`) and in a late result (one sent afterwards for the same call). A single difference exists: neither kind may include `tool_reference` blocks. A call that has to return those blocks gets exactly one result, which is both its first and its final one, sent after the tool has finished.